**Writing two OAuth scopes for a Managed Agents credential in Java**

The Slack scopes `channels:read` and `chat:write` are written together as `"channels:read chat:write"`, one string split by a space, when a new MCP OAuth credential is added to a Claude Managed Agents vault (beta). That string sits beside the token endpoint, the client ID, the refresh token and the client secret. All five values make up the credential's refresh settings, which the Anthropic Java SDK represents as `BetaManagedAgentsMcpOAuthRefreshParams`.

```java
BetaManagedAgentsMcpOAuthCreateParams.builder()
    .mcpServerUrl("https://mcp.slack.com/mcp")
    .accessToken("xoxp-...")
    .expiresAt(OffsetDateTime.parse("2026-04-15T00:00:00Z"))
    .refresh(BetaManagedAgentsMcpOAuthRefreshParams.builder()
        .tokenEndpoint("https://slack.com/api/oauth.v2.access")
        .clientId("1234567890.0987654321")
        .scope("channels:read chat:write")
        .refreshToken("xoxe-1-...")
        .clientSecretPostTokenEndpointAuth("abc123...")
        .build())
    .build();
```